**Why does my WebSearch parser crash on some results?**

*My Python Agent SDK code loops over the `WebSearch` output and reads a title from each result. I assumed every item is a dict with a title and URL, but it throws errors.*

That assumption is off in two ways. An item in `results` can be a plain string, and when it is a dict, it holds a `tool_use_id` and a `content` list, with the `title` and `url` pairs nested inside that list. Check the type first, as in this loop over the tool's output dict, here named `output`:

```python
for item in output["results"]:
    if isinstance(item, str):
        print(item)
    else:
        for link in item["content"]:
            print(link["title"], link["url"])
```

The output also includes `query` and `durationSeconds`, a float giving the search time in seconds.